**How to preinstall Claude Code in your own product**

These steps apply to a company that wants to preinstall or run Claude Code in its products or services, such as hosted sandboxes or other agent infrastructure. The conditions in steps 1 to 4 hold unless the company and Anthropic have mutually agreed otherwise.

1. **Agree to the Commercial Terms of Service.** Offering Claude Code this way requires Anthropic's Commercial Terms, plus two conditions: an unmodified binary, and no paying for, reselling, or intermediating Claude usage on end users' behalf.
2. **Install the binary as Anthropic publishes it.** Do not modify it, and run it in its published form.
3. **Leave every built-in authentication method in place.** You may not remove, disable, or restrict any of them. That includes the methods that let a user sign in with a Claude account or with their own API key.
4. **Have each end user bring a credential.** Each one authenticates with their own Anthropic API key, their own Claude subscription plan credentials, or their own credential for a third-party inference provider (Amazon Bedrock, Google Cloud's Agent Platform, Microsoft Foundry). The usage is billed directly to that user, under their own agreement with Anthropic or with the provider.
5. **Describe the product in plain text.** An accurate statement that your product runs Claude Code or has it preinstalled is allowed. Keep the Claude Code and Anthropic names and logos out of your product, feature, and company names and out of your logo, and do not suggest that Anthropic built, endorses, or is partnered with your product.
6. **Get written permission for anything further.** Other uses of Anthropic's names or logos require it and fall under Anthropic's Trademark Guidelines.